A cruise line has one Slack workspace per ship, all grouped under a single company account. Its fleet dashboard checks the newest ship's workspace, gets `404`, and tells the crew that the workspace belongs to someone else.

That conclusion can be wrong. In the Claude Tag API (beta, Claude Enterprise organizations only), an organization with an active connection to a Slack Enterprise Grid also owns every Grid workspace that no other organization has connected. Ownership and setup are separate, though. Until Claude Tag holds a settings record for such a workspace, three requests return `404`:

* Filtering List Slack Workspaces by the workspace's Slack ID
* Listing its channels
* Looking up a channel in it that isn't set up

Once the workspace is set up, the API handles it like any other. The dashboard should therefore show this `404` as "not ours, or not set up yet."